A dashboard showing $25.00 spent against a $25.00 cap does not prove that a Claude Managed Agents session has paused. The platform enforces the session budget on exact amounts, while the reported `list_cost` has been rounded to the nearest cent and may sit as much as half a cent above or below the true total. Code that compares the two numbers can therefore report a pause too early. The dependable indicators are a 400 in response to `user.message` and `stop_reason: budget_reached`.